**Q: I heard Thomson Reuters was working on AI for drafting motions and that Claude Fable 5 made it feasible. Did I get that right?**

You did, with the caveat that the work was in development. As of Anthropic's July 8, 2026 article, Thomson Reuters was developing advanced drafting capabilities for complex legal work, motion drafting among them. CTO Joel Hron described these as filings that professionals would otherwise "spend days or weeks perfecting," and he said the task "always required far too much context and precision" for earlier models. The article states that with Claude Fable 5 the task came within reach.